Tomás maintains a design-system repository and is tired of spelling out the same three files whenever he asks Claude Code for a new interface component. He wants those instructions saved once.

Delba de Oliveira's article on Claude Code verification loops includes an example skill for this job, stored at `.claude/skills/scaffold-component/SKILL.md`. A skill is a markdown file with frontmatter and a body. This one's frontmatter includes:

```
allowed-tools: [Read, Write, Edit, Bash, Glob]
```

Given a PascalCase component name, the body tells Claude to create three files under `src/components/<Name>/`:

1. `<Name>.tsx`, a function component with a typed props interface and a default export.
2. `<Name>.test.tsx`, a React Testing Library test that renders the component and asserts it mounts without throwing.
3. `index.ts`, which re-exports the default and any named exports.

It also points Claude to `src/components/Button/` as the reference pattern and asks it to match the `@/components/...` import alias style.